**Q: A Claude Code setting is marked "Host only". Does that mean I put it in the settings file on my own machine?**

No. `Host only` is a scope for keys that don't take effect from a user, project, local, or managed settings file. In Claude Code, such a key takes effect only through one of three routes:

- the `--settings` flag
- the Agent SDK's `settings` option
- the Agent SDK's `applyFlagSettings()` method

Adding a `Host only` key to `~/.claude/settings.json`, `.claude/settings.json`, or `.claude/settings.local.json` therefore won't apply it. When you launch Claude Code yourself, pass the key with `--settings`. When you build on the Agent SDK, use the `settings` option or call `applyFlagSettings()`.